**Account manager wants to CC the whole customer team on the enrollment link**

*On Claude Platform we create Verification Portal links for end customers. Our account manager wants to send each one to a big thread that includes outside consultants, figuring the portal will sort out who's allowed. Good idea?*

No. An enrollment link, the URL that lets an end customer connect their user profile to their own Anthropic organization, can be used by anyone who holds it until it expires. Give it only to the end customer it was created for.

Pick the recipient by role as well. The Verification Portal lets only an admin or owner of the customer's Anthropic organization link a user profile, so ask the customer who holds that role and deliver the link to that person.